**Quoting the instructions used in the Claude apps**

A writer preparing a talk about Claude Opus 5.6 would like to quote, word for word, the standing instructions that the model receives on claude.ai and in the Claude apps. There is no need to coax them out of a chat, because the text has been published. It is the model's system prompt, filed under system prompts in the Claude Platform release notes at https://platform.claude.com/docs/en/release-notes/system-prompts/claude-opus-5-6.